Before approving an experiment, a finance director asks her developer how long it will take and what it will cost. For the knowledge-wiki quickstart in anthropics/claude-quickstarts, one recorded figure exists. The run on the default `core` tier of 8 filings took 23 minutes and cost about $16 at list price. It used Claude Haiku 5.5 for the agents that read, Claude Sonnet 5.5 for the lead agent and the raw-documents baseline, and thinking at the platform's default. Only `core` was recorded, so the developer has no figure to give for `quickstart`, `mini`, `standard` or `full`. The quickstart's `skill.md` also cautions that a user's own run will vary with model choice and with API pricing at the time.